# Where Agent Skills run in the Claude API

Agent Skills are organized folders of instructions, scripts and resources that extend what Claude can do. In the Messages API you list them in the `container` parameter, and they execute inside the container provided by the code execution tool. Three properties of that container shape how a Skill has to be written.

First, the container has no network access, so a Skill's scripts cannot call external APIs. Second, packages cannot be installed at runtime, and a script may rely only on what comes pre-installed. Third, the environment is isolated: a request gets a fresh container unless it specifies the ID of an existing one.

A single request can list more than one Skill. Combining them makes sense when the task crosses document types or domains. Typical pairings are data analysis in Excel followed by a PowerPoint presentation, a Word report exported to PDF, and custom domain logic feeding document generation. This Python SDK `container` value pairs Anthropic's Excel and PowerPoint Skills:

```python
container = {
    "skills": [
        {"type": "anthropic", "skill_id": "xlsx", "version": "latest"},
        {"type": "anthropic", "skill_id": "pptx", "version": "latest"},
    ]
}
```

Skills that the task will not use should be left out, because including them impacts performance.

The list also interacts with prompt caching, which reuses a matching prompt prefix between requests. Skills are rendered into the system prompt in a fixed order, so sending an identical list produces an identical cacheable prefix and a cache hit. Going from `[xlsx]` to `[xlsx, pptx]` alters the prefix and causes a miss. An application that caches should therefore hold its Skills list steady across requests, order included.